Nothing about the structure of Messages API requests, responses or streaming events changes because of how Claude Haiku 5.5 counts text, but anything sized in tokens does. The same passage comes to approximately 30 percent more tokens than on Claude Haiku 4.5, a figure that varies with content. A token allowance fits less text as a result, and an inherited `max_tokens` value might truncate output of the same length. The cause is the tokenizer, which Claude Haiku 5.5 has in common with Claude 4.7 and later models.